Messages of many shapes share one event queue at a podcast network, and the developer wraps each Claude security snapshot in a hand-made envelope saying what it is and whose it is. The envelope duplicates what the payload already states.

A response from the Security posture endpoint of Claude Platform's Compliance API (`GET /v1/compliance/organizations/{organization_id}/security_posture`) labels itself at the top level:

```json
{
  "type": "security_posture",
  "organization_id": "91012d09-e48b-438e-a489-1bebfd8fa6f9",
  "comments_status": "not_enabled"
}
```

In this abridged example, `type` is the routing key, since it is always `security_posture`, and `organization_id` is the organization's UUID. Consumers should also keep `comments_status`, a string that says whether attestation comments were read. An attestation is a person's recorded statement about a control, and its `comment` is `null` both when none was saved and when `comments_status` is not `available`. With `not_enabled`, an empty comment does not show that none was written.